**Q: Do I hand Claude's Ruby tool runner my tool classes or objects made from them? And how do I dump the whole exchange afterward?**

Hand it instances, created with `.new`. In this example for the Ruby SDK's beta tool runner, `GetWeather` and `CalculateSum` are subclasses of `Anthropic::BaseTool`:

```ruby
client = Anthropic::Client.new

runner = client.beta.messages.tool_runner(
  model: Anthropic::Model::CLAUDE_OPUS_5_6,
  max_tokens: 1024,
  tools: [GetWeather.new, CalculateSum.new],
  messages: [
    {role: "user", content: "How warm is Madrid today? Also add 19 and 23."}
  ]
)

all_messages = runner.run_until_finished
all_messages.each { |msg| puts msg.content }
```

The runner executes the tools that Claude requests and returns their results to Claude. `run_until_finished` drives the loop to its end and gives back all messages rather than only the last, so the final line prints each message's content.